An existing PHP request to Claude Fable 5.2 gains a server-side refusal fallback through three edits in the Anthropic PHP SDK. Add the fallback model as `fallbacks: [['model' => 'claude-opus-4-8']]`. Add the beta header as `betas: ['server-side-fallback-2026-07-01']`. Then send both on the Claude API's beta call, so that the request goes through `$client->beta->messages->create()`.

```php
$message = $client->beta->messages->create(
    fallbacks: [['model' => 'claude-opus-4-8']],
    betas: ['server-side-fallback-2026-07-01'],
    model: 'claude-fable-5-2',
    maxTokens: 16000,
    messages: [['role' => 'user', 'content' => 'Draft a product announcement.']],
);
```